A newcomer opens a file in Anthropic's Rust client library to fix a bug and looks for a header saying whether a person or a tool wrote it. There is none, and she guesses that the folder will tell her.

It won't. The CLAUDE.md of anthropics/anthropic-sdk-rust explains that most of the repository is generated from the OpenAPI spec, with hand-written code on top. Generated files carry no marker comment, and hand-written methods, imports and whole blocks sit inside many of them. A file's location therefore doesn't show who owns a given line, and she is asked to check whether a line is generated before changing it.

These rules appear under "Rules every generated repository shares." They don't depend on the language, and the SDKs for the Claude API in other languages carry the same text.